Claude Code Analytics API is the name of an interface that Anthropic launched on September 10, 2025 for organizations using Claude Code. It opened programmatic access to usage metrics for Claude Code, aggregated by day. The launch announcement named three kinds of data among those metrics: productivity metrics, tool usage statistics, and cost data.